Alicia's tooling group reviews Claude Code plugins and publishes the accepted ones in a GitHub repository, but developers keep adding others from wherever they find them. A reminder in the handbook has changed little. The managed setting `strictKnownMarketplaces` restricts where plugins can come from:

```json
{
  "strictKnownMarketplaces": [
    {
      "source": "github",
      "repo": "acme-corp/approved-plugins"
    }
  ]
}
```

With this single entry, plugins can come only from the marketplace in `acme-corp/approved-plugins`; Alicia replaces that repository with her own. The key goes in `managed-settings.json`, or in the same JSON delivered through MDM or server-managed settings. It serves a different purpose from `extraKnownMarketplaces`, which a team commits in `.claude/settings.json` to register its marketplace on every clone.